Each September a university research office brings on a batch of grant coordinators. Its administrator, Lena, has been inviting them to the Claude Enterprise organization with an ordinary role and changing it by hand afterward.

She can skip that second step by selecting "Custom" as the role on the invitation itself. Owners, Primary Owners, and custom roles with the User Management permission set to "Can manage" can do this. Once the new member joins, their group memberships determine their access, through the custom roles assigned to those groups.

Two cautions apply. A Custom member who is in no group, or whose groups have no custom roles, can't access any products. And when provisioning uses SCIM directory sync with group mappings enabled, the identity provider's group-to-role mapping sets each role, so the member must be in an IdP group mapped to "Custom" to keep it.